**Don't leave Transcripts pointing at the old bucket**

Moving Sealed Safety Data to a new bucket covers only part of a workspace that also sends Transcripts and Safety Cases to the old Amazon S3 bucket. Enterprise Frontier Safeguards (beta) has a separate setting for those. Console users switch **Safety Case and Transcript storage** to the new bucket before saving. Admin API users include the new bucket's ID in the attach request they're already sending, in the field `transcripts_storage`.